To put all of a Claude API telemetry destination's traces settings back to the defaults used when a destination is created, an update request sends a single `null`. To adjust only some of them, it sends an object with those settings, and the ones left out remain at their stored values. Both actions use the `traces` parameter of `POST /v1/organizations/telemetry_destinations/{destination_id}`. The full reset looks like this:

```json
{"traces": null}
```